**Q: What kinds of tiny changes sneak in when chat history gets serialized and reloaded? I need a list to hunt for in our Opus 5.5 service.**

Look for four: interior whitespace, number formatting, key coercion, and content that flips between a plain string and a list of blocks. These drift when Claude API history passes through ORM objects, dataclasses or a "normalize" step. They matter on Opus 5.5 because of preserved thinking, the check that compares each `thinking` block's signed record of the earlier conversation with what you now send. That check tolerates only a specific, listed set of differences, so drift outside the set can invalidate the reasoning that follows it. Storing the request and response content verbatim and echoing it back avoids the problem at its root.